Grace, a freelance developer, has an app running inside Zoom that requests data from Zoom. One request comes back with nothing useful, yet no error appears anywhere she looks.

The quick reference in the zoom-apps-sdk skill, part of the Zoom plugin in anthropics/knowledge-work-plugins, has an entry for exactly this: "API call fails silently." It points to OAuth scopes, the permissions an app is granted, and the fix it gives is to add the required scopes in the Zoom Marketplace.

So Grace's first step is to open her app's Marketplace settings and add the scopes the failing call needs. The skill links this entry to `troubleshooting/common-issues.md`. This differs from a capability left out of `config()`, which the skill says throws an error instead of failing quietly.